According to plugin-dev's skill-development skill, packing a whole Claude Code plugin skill into one large SKILL.md is a mistake: it bloats context when the skill loads, and the detailed content is always loaded. Its bad example is a single 8,000-word file. The better layout keeps a core SKILL.md and moves detail into `references/`, so that detail loads only when needed:

```
skill-name/
├── SKILL.md  (1,800 words - core essentials)
└── references/
    ├── patterns.md (2,500 words)
    └── advanced.md (3,700 words)
```